**Q: We moved a classification job from Claude Opus 4.8 to Claude Fable 5.2. We never set `thinking`, so it stays off, right?**

No, the default differs. Claude Opus 4.8 leaves thinking off unless you ask for it. On Claude Fable 5.2 (`claude-fable-5-2`), a Messages API request with no `thinking` field runs with adaptive thinking, where the model determines when and how much to think.

That affects both your bill and your limits. Thinking tokens are billed as output tokens, and `max_tokens` covers the thinking plus the response text, so revisit the value you chose for Opus 4.8. To get less thinking, lower the `effort` parameter, which controls how deeply the model thinks. You can't switch thinking off: `thinking: {type: "disabled"}` returns a 400 error on Fable 5.2.